**Q: What can `calendar:write` do in Zoom's classic scopes?**

`calendar:write` and its counterpart `calendar:write:admin` are each associated with the same 16 APIs, as listed in the classic OAuth scopes reference of the Zoom plugin in Anthropic's knowledge-work-plugins repository. They fall into five groups:

- Events (6): insert, quick add, import, update, move to another calendar and delete.
- Calendars (3): create a secondary calendar, update a calendar and delete a calendar owned by a user.
- The user's own calendarList (3): insert, update and delete calendars in it.
- ACL rules (3): create, update and delete.
- Settings (1): patch the authenticated user's calendar settings.